At a design agency, staff applied their Claude Desktop configuration themselves in the app. The administrator, Femi, wants to stop them from running sessions on remote machines over SSH, and his first draft sets the allowed hosts to `"none"`.

On devices where users applied the configuration locally, the allowlist belongs in Claude Code's own `sshHostAllowlist` setting, deployed in a Claude Code managed-settings file or OS policy. Putting the key in Claude Desktop's own machine-scoped profile is a different route. To turn SSH off through Claude Code's managed settings, Femi writes an empty list:

```json
{
  "sshHostAllowlist": []
}
```

The word doesn't do the same job. In Claude Desktop 20.10192.0 or later, a word in place of the list, such as `"none"`, counts as the name of a host. If he later wants to allow some servers, he puts their hostnames in that list.